**Can thinking be turned off on a Claude model?**

Turning thinking off with thinking type 'disabled' is something the Claude Models API reports per model. False means precisely that sending the type draws a 400 from that model, and models without thinking support show true. Even with a true value, rejection remains possible on other grounds, for example when the chosen effort level is one the model does not permit with thinking off. This answer is found under the `disabled` key of the `ThinkingTypes` object.

```json
{ "disabled": { "supported": true } }
```